A nightly Ruby script turns a backyard weather station's readings into a short forecast note with Claude. Its author signed in with `ant auth login`, and one evening the Claude API started answering with authentication errors, although nothing in the script had changed.

The access token stored by that sign-in has expired. The Anthropic Ruby SDK doesn't renew this token, so requests fail with an authentication error once it runs out. One command refreshes it:

```bash
ant auth print-credentials --access-token > /dev/null
```

Renewal is conditional: the command renews the token and saves the new one if the current token has expired or expires within 2 minutes. The `> /dev/null` redirect keeps the token itself out of the terminal and the script's logs. Should the command warn that it couldn't renew the token, the author signs in again with `ant auth login`.